**Is Claude API tool result clearing all or nothing across tools? My web searches hold facts the agent needs later, but other tool output can go.**

You can protect individual tools. The `clear_tool_uses_20250919` strategy in context editing, a beta feature turned on with `context-management-2025-06-27`, takes an `exclude_tools` option: a list of tool names whose uses and results are never cleared. It is unset by default, so no tool is exempted by name until you add one.

To preserve web searches in a Python request where the tool is declared with `"name": "web_search"`, pass:

```python
context_management = {
    "edits": [
        {
            "type": "clear_tool_uses_20250919",
            "exclude_tools": ["web_search"],
        }
    ]
}
```

Protected results stay available as important context, and they also continue to occupy space in the context window.